# How to run the AskUserQuestion HTML previews demo

This Claude Agent SDK demo (`ask-user-question-previews` in anthropics/claude-agent-sdk-demos) shows the `AskUserQuestion` tool, which Claude uses to ask clarifying questions, with HTML previews enabled. Options that would normally be text labels come with a rendered fragment that the user can look at before picking.

**Before starting.** Install Node.js 18+ and have one form of authentication: an Anthropic API key or an existing `claude login` session. The login session works because the SDK runs the Claude CLI, and the CLI's stored OAuth credentials are picked up automatically.

1. Install the dependencies.

```bash
npm install
```

2. Create the environment file, then open `.env` and put your API key in place of the placeholder. Skip this step if you have already run `claude login`.

```bash
cp .env.example .env
```

3. Start the dev server.

```bash
npm run dev
```

4. Open http://localhost:5173. The prompt field already holds a branding assistant scenario, so click **Run**.

**What to expect.** Claude takes the branding decisions (color palette, typography, vibe) one at a time and shows options as live HTML mockups. Click a card to choose it, or type a free-text answer when none fits. Each preview is a full HTML fragment, so generation can take a moment, and the status line reports progress. The demo is one-shot: after one prompt and its round of questions, Claude presents a final plan and the run ends.